Two receivers sit behind a veterinary clinic's appointment assistant: one sends reminders, the other feeds a dashboard. The developer copied the verification value from the first into both configs and planned to look up the second one later. Now the dashboard rejects every message as forged.

Claude Managed Agents webhooks (beta, on the Claude API and Claude Platform on AWS) give each endpoint its own signing secret, so one endpoint's secret can't verify another's deliveries. The secret is a 32-byte value prefixed with `whsec_`, generated when the endpoint is created in the Claude Console and shown only that once. It has to be stored securely at that moment and set as `ANTHROPIC_WEBHOOK_SIGNING_KEY` for the receiving server.

The same rule applies to replacements. If the clinic creates a new dashboard endpoint, it comes with a fresh secret, and the variable must be updated to match.